A demand generation marketer has 130 companies that her sales team contacted and that never opened a deal. She has agreed to have Claude save them as one list in Common Room and asks whether they all go in at once.

They go in batches. The roi-attribution skill in Common Room's partner-built plugin has Claude create a segment, a named group of organizations, with `commonroom_create_segment` (entityType `organization`, no filter). Claude then adds the organizations with `commonroom_update_object`, up to 100 organizations per call. Her 130 companies therefore need at least two calls, for example one of 100 and one of 30.

The organizations are the ones Claude found by domain with `commonroom_list_objects`, objectType `Organization`. When the calls are done, Claude reports what was added and anything that was rejected, with the reason.